**Which half of an analysis job can be fetched back**

A developer uploads a CSV for the code execution tool, and Claude produces a chart from it. Of these two files, only the chart can be retrieved through the Files API, because downloads are limited to output created by skills or the code execution tool. Requesting the CSV's content gets a 400 error, so keep your own copy of anything you upload. The metadata field that reveals the difference is `downloadable`, which is `false` for every uploaded file.